**When is Anthropic's "Communicating clearly" prompt text worth adding for Claude Fable 5.2, and who does it assume is reading?**

Add it to the system prompt when Claude Fable 5.2 writes final reports or handoffs. People reading those after long agentic work usually haven't seen the tool calls or files behind them. The text begins:

```text
# Communicating clearly
Write for an intelligent but low-context reader. The person reading has not seen your tool calls, your reasoning or the files you opened, and may be switching in from other work.
```

So the assumed reader is capable but wasn't there. The text goes on to say that messages should generally be self-contained, so the reader understands them without digging for other context. Adjust it to your readers and your product.